Agencies that run benefit, tax, and case systems several decades old are the audience Anthropic names for its legacy modernization use case. The aim is to update a COBOL backlog "years ahead of plan," in Anthropic's words. Architecture decisions and approval of each merge stay with the agency's own engineers. Reading the old systems, documenting unrecorded logic, writing tests, and porting modules to modern languages are the parts assigned to Claude Code.